**Halfway through rewriting a "load more" button**

A translation agency's dashboard lists files with the header `anthropic-beta: managed-agents-2026-04-01` and without `files-api-2025-04-14`. A developer modernizing the "load more" button plans to send the old position marker and the new one together, just to be safe.

The Files API doesn't allow that mix. With this header combination, `GET /v1/files` still accepts the older cursors `before_id` and `after_id` as a compatibility allowance, but they can't be combined with `page` or `ids[]`. Each request has to use one style.

The allowance is also tied to that one beta version. Later Managed Agents beta versions receive the plain shape, without it, and requests with no beta header get a 400 error for `before_id` or `after_id`. The lasting approach is to read `next_page` from the list response and pass it back as the `page` query parameter.